**Q: If I put an HTML comment in my CLAUDE.md, Claude can never see it in Claude Code, right?**

That's mistaken, because the hiding applies to only one way of loading the file. Claude Code 2.1.72 changed how HTML comments in CLAUDE.md are handled. These are comments written in this form:

```html
<!-- ... -->
```

When CLAUDE.md is auto-injected, the comments are hidden from Claude. When the file is read with the Read tool, the comments remain visible. A comment therefore stays out of the automatically injected content, but it still appears whenever CLAUDE.md is opened through the Read tool.